**Compose terminal setup, variable by variable**

The Compose terminal is the shell where you run Docker Compose commands for self-hosted Claude Managed Agents, for example to turn on the preview Files API. Three `ANTHROPIC_*` variables get unset, because Compose would pass them to the server for model calls. `COMPOSE_FILE` is needed when the stack has extra Compose files, and it lists all of them, including `docker-compose.yml` and any `docker-compose.override.yml`. A custom project name is exported as `COMPOSE_PROJECT_NAME`.

```bash
unset ANTHROPIC_BASE_URL ANTHROPIC_API_KEY ANTHROPIC_AUTH_TOKEN
export COMPOSE_FILE=docker-compose.yml:docker-compose.egress.yml
```